**Commands and skills in the Data Analyst plugin, compared**

The Data Analyst plugin (`data`) in Anthropic's repository anthropics/knowledge-work-plugins provides six slash commands and six skills. A command is described by the action it performs when the user types it, while a skill is described by the area of practice it covers. The two sets overlap in subject but do not line up one to one by name.

**SQL.** The command `/write-query` writes optimized SQL for the user's dialect with best practices. The skill `sql-queries` covers SQL best practices across dialects, common patterns and performance optimization.

**Exploration.** With `/explore-data`, the user profiles and explores a dataset to understand its shape, quality and patterns. The skill `data-exploration` spans data profiling, quality assessment and pattern discovery.

**Analysis.** Data questions, from quick lookups to full analyses, go to `/analyze`. Among the skills, `statistical-analysis` deals with descriptive statistics, trend analysis, outlier detection and hypothesis testing.

**Charts.** The command here is `/create-viz`. The skill `data-visualization` addresses chart selection, Python visualization code patterns and design principles.

**Dashboards.** The command is `/build-dashboard`. The skill `interactive-dashboard-builder` handles HTML/JS dashboard construction with Chart.js, filters and styling.

**Checking work.** The command is `/validate`. The skill `data-validation` comprises pre-delivery QA (quality assurance), sanity checks and documentation standards.

In the plugin's README, the commands appear in the order `/analyze`, `/explore-data`, `/write-query`, `/create-viz`, `/build-dashboard` and `/validate`. The skills are listed as `sql-queries`, `data-exploration`, `data-visualization`, `statistical-analysis`, `data-validation` and `interactive-dashboard-builder`.